An engineering manager named Tomás answers the same kind of question in his team's Slack channel several times a day. Each time, he leaves Slack, looks something up in one of the team's tools, and pastes the result back. He wonders whether an assistant in the channel could do the lookup itself.

Claude Tag, which adds Claude to a Slack workspace as a member, covers this case. When Claude works in a channel, the tools connected to that channel are available to it. Tomás or a teammate adds Claude with `/invite @Claude`, tags it with the request, and Claude can use the channel's connected tools in working out its reply in the thread. What Claude can reach differs between a DM, a public channel and a private channel, so the place where Tomás asks matters.